# Worked example: `allowWrite` is set, yet Claude Code's sandboxed writes still fail

A developer uses Claude Code with Bash sandboxing on, and a command Claude runs fails to write into `~/work`. That folder is neither a hidden credential folder like `~/.aws`, where the command would have to run outside Claude Code, nor a protected path, which would have to be edited outside Claude Code. It is an ordinary folder outside the writable folders, so she adds it to `sandbox.filesystem.allowWrite`. She is on Linux, where, as on WSL2, the folder must exist, and it does.

The write still fails. The CLI, at v2.1.341 or later, warns `Sandboxed commands can't write through your symlinked home folder`, and `/status` lists the path. Her home directory goes through a symlink, which blocks `~/` paths allowed by `allowWrite`, `permissions.additionalDirectories`, or an `Edit` rule.

She manages her own settings; otherwise her administrator would do the rest. Running `cd ~ && /bin/pwd -P` prints `/data/you`.

Deny entries get their real paths first. Her `denyRead` entry lies inside the allowed folder, and the sandbox may not enforce it without one. She also checks `denyWrite`, `credentials.files`, and the `Read` and `Edit` deny rules in every settings file for entries that match, contain, or sit inside an allowed path. Only then does she extend `allowWrite`, keeping all `~/` entries:

```json
{
  "sandbox": {
    "filesystem": {
      "denyRead": ["~/work/secrets", "/data/you/work/secrets"],
      "allowWrite": ["~/work", "/data/you/work"]
    }
  }
}
```

Permission rules take a `//` prefix for real paths: a deny rule reads `Read(//data/you/work/secrets/**)`, and `Edit(//data/you/work/**)` joins `Edit(~/work/**)`. Any `allowRead` entries inside those paths need real paths as well.